Shoppers at a hardware store's help kiosk walk away before the answer appears, although the kiosk's metrics show Claude API responses starting quickly. The metric and the shoppers are watching two different moments.

Time to first token (TTFT) ends when the response starts, even if that first token is thinking. Time to first visible output ends at the first output a person or the application can use: the first text, or the start of a tool call. When the model thinks first, that usable output comes only once the thinking is done, so it can arrive many seconds later than TTFT.

Latency is judged on the wait users actually feel, which at this kiosk is the wait for readable words. The developer should record both timestamps per request and treat time to first visible output as the number to bring down.